**Removing a single spend limit through the Claude API**

To remove one spend limit from an organization programmatically, send an HTTP `DELETE` request to `/v1/organizations/spend_limits/{spend_limit_id}`, with the limit's ID filled into the path. The Claude API reference calls this operation Delete Spend Limit and groups it with the beta organization endpoints. It applies to per-user overrides in Claude Enterprise organizations and, in an early access preview, to organization and workspace limits in Claude Console organizations.